Priya builds the support console for a regional furniture retailer, and she has added Zoom's cobrowse SDK to it. Testers report that the screen looks identical before a session begins, while it runs and after it is over, so nobody can tell what stage they are in. She wants the interface to follow the session.

The partner-built Zoom plugin for Claude, in Anthropic's knowledge-work-plugins GitHub repository, addresses this in its cobrowse-sdk skill. The skill's Session Events example page, `examples/session-events.md`, advises using SDK session events to track lifecycle transitions, meaning a session's moves from one stage to the next, and updating the UI accordingly. For Priya, that means tying each change in her console's display to the session events that the SDK provides.

The example page names no individual events. It points to the official API and Features documentation, where Priya would look next.